The array form of `system` is what manual caching of a system prompt uses in the Claude API TypeScript SDK. Each entry is a text block with `type: "text"` and a `text` value, and the block to be cached also gets `cache_control: { type: "ephemeral" }`. The marker goes on the block itself, not on the request.

```typescript
const response = await client.messages.create({
  model: "claude-opus-5-6",
  max_tokens: 16000,
  system: [
    {
      type: "text",
      text: "You are an expert on this large document...",
      cache_control: { type: "ephemeral" },
    },
  ],
  messages: [{ role: "user", content: "Summarize the key points" }],
});
```